**Questions and answers on the notebooks of the Building Effective Agents Cookbook**

*Where does the Building Effective Agents Cookbook live?*
It sits in the patterns/agents directory of anthropics/claude-cookbooks, Anthropic's GitHub repository of code and guides for building with Claude. Its README links to Jupyter notebooks for detailed examples.

*Which notebooks have a multi-agent topic in the title?*
Two do. The file `latency_multi_agent.ipynb` carries the title Multi-Agent Teams Under Latency Pressure and Budgets, and `async_multi_agent_orchestration.ipynb` carries the title Async Multi-Agent Orchestration.

*Is there a notebook with human feedback in its title?*
Yes. It is called "Build a Self-Improving Harness from Human Feedback," and within patterns/agents it is found at `self_improving_harness/self_improving_harness.ipynb`. The folder and the file share the name self_improving_harness.

*What does the cookbook class as Advanced Workflows?*
Evaluator-Optimizer and Orchestrator-Subagents are the two workflows under that heading.

*Do those two names also appear among the notebook titles?*
The Evaluator-Optimizer Workflow notebook, `evaluator_optimizer.ipynb`, repeats the first name exactly. The closest title to the second is Orchestrator-Workers Workflow, in `orchestrator_workers.ipynb`. A further notebook, Basic Workflows, is stored as `basic_workflows.ipynb`.

*Are the multi-agent and harness notebooks named in the list of Advanced Workflows?*
No. That list contains only Orchestrator-Subagents and Evaluator-Optimizer. The two multi-agent notebooks and the self-improving harness notebook appear among the links under the README's Getting Started heading.